**How do I tell Claude which scopes to ask for when someone connects to my remote MCP server?**

Add a `scope` parameter to the `WWW-Authenticate` header of the `401` response that your MCP server returns to unauthenticated requests. That parameter controls which OAuth scopes Claude requests.

If you leave `scope` out, Claude takes the scopes from your protected resource metadata, the RFC 9728 JSON document that describes your MCP server, and requests whatever it advertises in `scopes_supported`.

Two details matter here. The header has to arrive on a `401`, because Claude ignores `WWW-Authenticate` on a `200` response. Claude also appends `offline_access`, to obtain a refresh token, when your authorization server metadata lists that scope in its own `scopes_supported`.